**Decision Guide: Matching a Task to a Slack AI Feature**

Slack offers several AI features that Claude models enhance. This guide pairs common needs with the feature that Anthropic's case study on Slack describes for each.

**You have a specific question and do not know where the answer was posted.** Use AI-Powered Search. You ask in natural language, and the search looks for relevant information across all content, which includes conversations, threads and files. It suits cases where the answer could be in a document as easily as in a message.

**You are behind in several channels and want to know what matters first.** Use AI-Generated Recaps. A recap puts important messages and unread mentions first and gives a concise overview of priority discussions across channels.

**You need a record of what happened in a huddle.** Turn to Slack's productivity-boosting tools, where Slack's AI acts as an intelligent assistant. One of its jobs is helping users create detailed meeting notes from huddles.

**You want to build a workflow.** The same productivity-boosting tools apply, since the assistant also helps users build workflows inside the platform.

A quick way to sort these is by what you start with. A question points to search, a backlog of unread activity points to a recap, and something you want to create, whether notes or a workflow, points to the assistant tools.

On access, the case study lists among Slack's results with Claude that its AI respected content and channel permissions, and it presents this as a matter of enterprise security.